Safety is read before anything else in a report reply: lockout lines open it in full and are not counted toward the word limit, and each safety-flagged record, record under "Blocked — safety status unknown", or "Safety status: not assessed" gets its own line. After that, the order runs site, production day and data freshness; good output against plan plus OEE or the reason it is not computed; at most three exceptions; today's waiting decisions (or "No decisions waiting today."); and the page's URL or path. This six-item, one-sentence-each layout is the report summary set by Claude for Manufacturing's `shared/replies.md`.